A game studio's dialogue tool tries to disconnect a client's billing, and the call comes back with a `503`. The developer can't tell whether anything was disconnected.

In Linked billing, part of the Claude Platform OAuth beta, a `503` from the unlink endpoint (`POST /v1/user_profiles/{id}/unlink`) signals that it might have ended only some of the connections, the records tying the customer's Claude organization to their user profile. To finish the job, take each `connection_id` that you had stored before the failed call and send a revocation request for it to `https://auth.claude.com/v1/oauth/revoke`, using your app's client authentication. This recovery has no time limit. It ends whatever remains, and a connection that the customer created after the failure is left untouched.